**So the beta Skills namespace returns the stable shapes now. Does that mean I import plain `Skill` and `SkillVersion` for its results?**

The shapes match, but the type names keep a `Beta` prefix. On Anthropic SDK releases that no longer send `skills-2025-10-02` (Python 1.2.0, TypeScript 0.122.0, Go 1.68.0, Java 2.59.0, PHP 0.45.0, Ruby 1.67.0, C# 12.44.0, and later), `client.beta.skills` returns `BetaSkill`, `BetaSkillVersion`, `BetaDeletedSkill`, and `BetaDeletedSkillVersion`. The unprefixed `Skill`, `SkillVersion`, `DeletedSkill`, and `DeletedSkillVersion` are the non-beta response types of the Skills API.

PHP is the exception for two of them. Through `$client->beta->skills`, the version types are named `SkillVersion` and `DeletedSkillVersion`, without the prefix, while `BetaSkill` and `BetaDeletedSkill` keep it.